**Series labeled `session_id` and `client_platform` that vanish at session end**

On a Claude Code self-hosted runner (public beta, Team and Enterprise plans), per-session series carry `session_id` and `client_platform` labels and disappear once their session is over, because the runner adds the labels and evicts the series. The data reaches the runner over OTLP: it redirects the exporter of each session's child process to a receiver on the health port that accepts loopback traffic only. This behavior is the pass-through of session-child metrics, and it happens only when the runner's `--capacity` is above one.